**Counter-Demand or Standalone: Two Outcomes of `demand-received` Compared**

In the litigation-legal plugin of Anthropic's claude-for-legal repository, the `demand-received` skill has Claude triage a demand letter sent to the company. Among the outcomes available at its handoff step, one moves toward an answer and another leaves the letter where it is. Both depend on the skill's recommendation and the user's confirmation.

| | Counter-response as an outbound demand | Standalone |
|---|---|---|
| Where the work goes | It is handed off to `/demand-intake`. | It stays in the plugin's `inbound/` folder. |
| What is carried forward | The counterparty, context from the triage, and the desired outcome as the response are passed along. | No handoff takes place. |

A counter-response means that the company answers with a demand letter of its own. The skill instructs Claude to give `/demand-intake` the three inputs in the table, so the outbound letter starts from what the triage established about the other side and the dispute.

A standalone demand is left in `~/.claude/plugins/config/claude-for-legal/litigation-legal/inbound/`. The portfolio, which is the plugin's record of the company's matters, is not changed.

The two outcomes have one thing in common: in neither case does `demand-received` send anything to the other party. The skill stops at the triage decision. Even when the user picks a counter-response, the draft itself is written in a different skill, `demand-draft`.